An instruction that should apply everywhere in a Claude Code project, and do so automatically, has to reach the context of each session. Twilio's Michael Carpenter, drawing on his Feature Factory project, points to the file that does this: it is loaded into context at every session. That file is CLAUDE.md, and Carpenter rates it the most powerful tool a developer has in such a project.